Family historians often correct themselves: the ancestor entered in turn three as born in 1842 turns out to be from 1824. A genealogy assistant on Claude Sonnet 5.5, running with thinking type `"between_tools"`, overwrites the old message with the correction.

Overwriting matters because a thinking block's `signature` records the conversation before it, and Claude Sonnet 5.5 checks on replay that this prefix is unchanged. The `drop_block` behavior, in which the API discards mismatched blocks, is unavailable: `"between_tools"` does not accept `block_binding`, and sending both returns a 400.

Two approaches remain:

1. Keep the history append-only. Add the corrected year as a new message and leave turn three alone.
2. Make the edit, then remove the thinking blocks from turn three onward before sending.